A lab equipment rental site asks Claude for booking details as JSON and passes the reply straight to its parser. Its only branch is "request succeeded, so parse." The developer is moving from Claude Opus 5.5 to Claude Opus 5.6 and wants to know if that shortcut is safe.

It needs one more branch. With structured outputs or strict tool use, the features that hold a response or a tool call to a schema, Claude Opus 5.6 can in rare cases produce something that doesn't match. Such a response can carry the stop reason `schema_enforcement_failed`, a value that Claude Opus 5.5 doesn't return. The site should read the stop reason first and handle that failure before parsing any JSON or running a strict tool call. If the site also runs on Amazon Bedrock, the mismatch arrives there as an error instead of this stop reason.